**The WorkOS Connector for Claude: An Overview**

WorkOS is an enterprise-identity platform. Its listing in the Claude marketplace says that leading AI and SaaS companies trust it for SSO (single sign-on), Directory Sync, AuthKit user management, RBAC (role-based access control), FGA (fine-grained authorization), Vault and audit logging. The connector listed there is WorkOS's official one, and its purpose is to bring that control surface into Claude.

With the connector added, a person manages a WorkOS workspace by writing to Claude in plain language. Behind those requests sits the same API that powers the WorkOS Dashboard.

Typical requests include looking up an organization, auditing a user's memberships, checking an SSO connection, inspecting a Directory Sync (SCIM) setup, and reviewing roles and permissions. Requests can also change things: the connector covers 300+ operations spanning the WorkOS platform.

Reading data is one large part of the connector's work. Claude can query:

- organizations
- users and memberships
- SSO connections
- Directory Sync directories and users
- roles, permissions and groups (RBAC)
- audit logs and events
- AuthKit applications
- domains
- webhooks

This list is not exhaustive, since the listing ends it with "and more." Several entries line up with the platform areas named above. SSO connections belong to SSO, directories and their users belong to Directory Sync, and audit logs and events belong to audit logging.